The Voluum plugin for Claude connects Claude to Voluum, a performance-marketing tracking and analytics platform. According to its Claude marketplace listing, the plugin supports four kinds of work: querying campaigns, offers, landers and traffic sources; running reports and breaking them down; managing automation rules; and optimizing paid-traffic campaigns. The listing says all of this is done in natural language.